The FDA clinical protocol template in the clinical-trial-protocol skill of Anthropic's anthropics/healthcare repository addresses incomplete data for secondary endpoints in Section 9.4.3. For each such endpoint, the protocol should describe how missing data will be handled, for example the type of imputation technique, if any, with a justification. It should also describe the approach to outliers, nonadherence and participants lost to follow-up.